Many visitors to Marguerite's subscription service begin signing up and never finish. As the growth lead, she wants to see at which step they leave and which paths they take through the site. Her company's usage data is in OpenReplay.

The OpenReplay plugin for Claude, found at claude.com/marketplace/plugins/openreplay, lets users build interactive cards on that data. Its listing names what the cards are for: tracking trends, exploring web analytics, mapping user journeys, catching drop-offs with funnels, and monitoring web vitals, errors, and slow queries.

Two of those uses answer her question. A funnel follows users through a sequence of steps and exposes drop-offs, the points where people quit. A user journey map shows the routes they follow. Marguerite adds the plugin through "Add to Claude" and builds one card of each kind for the signup flow.